**Server-to-Server OAuth and Zoom Team Chat chatbots**

Server-to-Server OAuth is not a fit for Zoom Team Chat chatbot features, according to the team-chat skill of the partner-built Zoom plugin in Anthropic's knowledge-work-plugins repository. The skill lists this among its common pitfalls. The auth model that it gives for messages and actions that appear as a bot is client credentials, used with the Chatbot API.